"My bot says it will check, and then nothing happens," reports a developer of a bike courier dispatch chat. His raw HTTP client prints only the first piece of the reply from the Claude Messages API, so it shows "Let me check the weather." and stops. The request for the lookup is in the next piece. When Claude calls a tool declared in the request, it responds with a `tool_use` content block, and a `text` block can come before it in the same assistant content array:

```json
[
  {"type": "text", "text": "Let me check the weather."},
  {"type": "tool_use", "id": "toolu_abc123", "name": "get_weather", "input": {"location": "Paris"}}
]
```

His client should select blocks by `type`. The `tool_use` block gives the `name` of the tool to run, an `input` object with the arguments, and an `id` that the returned result must reference.